`inference_geo`, `allowed_inference_geos` and `default_inference_geo` are the three controls over where model inference runs on Claude Platform on AWS. The first is a request parameter that sets the geography (US or Global) for one call, and it is supported on Claude 4.6 and later models. The other two are workspace-level controls. A configured `default_inference_geo` supplies the geography for any request that omits `inference_geo`, and such a request uses `global` when the workspace has no default.